A network engineer maintains a proxy that forwards only `/v1/messages` to Anthropic. The commerce team wants to run the Managed Agents version of the agents in Anthropic's commerce-agents repository through it and asks him whether anything has to change.

Several routes must be added, because a gateway that fronts only `/v1/messages` does not serve this path. The gateway at `ANTHROPIC_API_URL`, the address the deploy script posts to, must proxy:

- `/v1/skills`, which is multipart
- `/v1/agents`
- for the host application, `/v1/environments`, `/v1/sessions` and the session event stream

All of these need the `anthropic-beta` headers left intact, so any rule that strips those headers has to go. In the repository's support matrix, Managed Agents works with an in-house gateway through a pass-through proxy for the deploy script and the session endpoints.